**Which messages to send Claude on Amazon Bedrock after running a tool**

Three messages belong in the request that follows a tool call, because tool use with Claude on Amazon Bedrock depends on keeping the complete message history. The user's original question comes first. Claude's reply comes next, including its explanatory text and the `toolUse` part in which it asked for the tool. Last is a new message with the user role, whose content is the tool's output in the form of a ToolResult part.